**Q: I put `"disabled": true` under `sandbox.filesystem` in `~/.claude/settings.json` on my work laptop, and Claude Code still isolates the filesystem. What's overriding me?**

Probably your organization's managed settings. `sandbox.filesystem.disabled` has user or managed scope, and Claude Code disregards a `true` from user settings or the `--settings` flag when managed settings do any one of the following:

- set `sandbox.filesystem.disabled` to `false`
- set any other `sandbox.filesystem` key
- include a `sandbox.credentials.files` entry with `"mode": "deny"`
- set `sandbox.credentials.preset` to `"standard"`

Some managed configuration doesn't lock the key: valid `mask` entries, `envVars` entries, and `Read` or `Edit` deny rules leave your choice in effect. When the `true` does apply, sandboxed commands can write anywhere you can, so use it only for trusted workloads.